**Claude Opus 4.6, Sonnet 4.6 and Mythos Preview in the Anthropic C# SDK**

Claude Opus 4.6 entered the Anthropic C# SDK in version 12.4.0 on 2026-02-05, together with adaptive thinking. Version 12.5.0 (2026-02-12) enabled fast mode for `claude-opus-4-6`. The model `claude-sonnet-4-6` was released in version 12.6.0 on 2026-02-17, and support for `claude-mythos-preview` was added in version 12.12.0 on 2026-04-07.